Can a Messages API caller cap Claude Sonnet 5.6's reasoning at a set budget, or stop it from thinking altogether? Neither is allowed, and trying can draw a 400 error. The model works out for itself whether to think and how much, and this mode, called adaptive thinking, is the only one it takes. A request builder therefore has a simple choice for the `thinking` field, named `Thinking` in C# and Go: leave it unset, or give it the type `"adaptive"`. Both forms are valid on Claude Sonnet 5.6.